# Comparison: Two Overlapping Column Pairs in the claude-for-legal M&A Diligence Schema

"M&A Diligence — Standard" is the default buy-side contract review schema in the tabular-review skill of the corporate-legal plugin, part of Anthropic's claude-for-legal repository. Two pairs of its columns share vocabulary but ask different questions. All four columns are of type `classify`, meaning that each has a fixed list of options.

## `change_of_control` and `assignment`

| | `change_of_control` | `assignment` |
|---|---|---|
| Question | Whether the agreement addresses a change of control of the target, what triggers it and what happens | Whether the target can assign the agreement and what restrictions apply |
| Options in both | `silent`, `consent_required`, `consent_not_unreasonably_withheld` | `silent`, `consent_required`, `consent_not_unreasonably_withheld` |
| Options in one only | `automatic_termination`, `notice_only`, `counterparty_right_to_terminate` | `freely_assignable`, `assignable_to_affiliates`, `non_assignable` |

Each column offers six options. Three are common to both, and the other three are particular to the column.

## `exclusivity` and `most_favored_nation`

The `exclusivity` column is labelled "Exclusivity / Non-Compete". Its prompt is "Does the agreement restrict either party from competing or contracting with others?" It has seven options: `none`, `exclusive_supplier`, `exclusive_customer`, `non_compete`, `non_solicit`, `territory_restriction` and `most_favored_nation`.

That last option has the same name as a separate column. The `most_favored_nation` column, labelled "MFN / Pricing Protection", where MFN stands for most favored nation, asks "Is there a most-favored-nation or pricing protection clause?" Its four options are `none`, `mfn_pricing`, `price_matching` and `benchmarking_right`. The string `most_favored_nation` is therefore both a value inside `exclusivity` and a column `id` of its own.